**Block reads outside workspace folders** is a Claude for Government setting, available on Claude Desktop 1.46388.1 or later, that narrows what sandboxed shell commands in Code sessions can read. While it is off, a command inside the sandbox can read any file on the device that the user's account can open. Write access is narrower: a command can create or change files in the session's folder, the other folders **Allowed workspace folders** permits, and temporary locations. Sandboxed commands run without asking the user first by default.